**How to add an approval step before Claude's tool calls run**

Suppose an operations assistant built on the Claude Messages API has a tool that restarts a server, and an engineer should confirm each restart. The SDK tool runner, a beta helper, runs tools automatically when Claude calls them. Human-in-the-loop approval is one of the cases for the manual loop instead, along with custom logging and conditional execution. In the manual loop, your code handles tool calls, tool results and the conversation.

**Step 1: read the call.** Parse the `tool_use` block in Claude's response. This is the call that the engineer will review.

**Step 2: ask for approval.** Present the call and wait for a decision before running the restart tool.

**Step 3: report back.** Format a `tool_result` response for Claude. Parsing `tool_use` and formatting `tool_result` are the two core tasks of handling tool calls.

**Step 4: cover failures.** If the restart goes wrong, handle the error with `is_error`. The tool runner would have done error wrapping for you, so this duty is now yours.

**Step 5: maintain the conversation.** Keep the state and send the next request yourself.

An assistant whose tools need no approval, such as one that only adds numbers, can stay on the tool runner. With the Messages API it is supported in beta for all models across seven platforms: the Claude API, Microsoft Foundry, Amazon Bedrock, Amazon Bedrock (bedrock-runtime), Claude Platform on AWS, and both the Google managed and Anthropic managed versions of Claude Models on Google Cloud.